**My health check treats any 404 from the transparency log as an outage, and it fired right after onboarding. Bad assumption?**

Yes. The transparency log (beta) does not exist at the moment Access Transparency is enabled. It is created by the first Access Transparency event recorded for your organization after enablement, and every transparency log endpoint returns `404` until that happens. Have the health check tolerate `404` until your first event is recorded.

The log is part of Access Transparency, which is available to eligible customers, and Anthropic maintains it for your organization once that feature is on. You read it through the Compliance API with the key and scope you already use for the Activity Feed: a Compliance Access Key with `read:compliance_activities`.